`https://platform.claude.com/docs/en/release-notes/overview.md` is where Claude Platform publishes its Release Notes. The entries there carry dates and report additions and changes of four kinds: models, features, parameters and defaults. Reading the recent entries shows what has been added to or altered on the platform and when. Since the address ends in `.md`, a web fetch tool or `curl` receives the page as Markdown.